`fetchUI()` is the call that launches a video channel in the Zoom Contact Center Android SDK, according to the lifecycle guide in the partner-built Zoom plugin in Anthropic's knowledge-work-plugins repository. Before making the call, the app configures preview and auto-join options as needed. The guide notes that login is typically internal for the video flow, so its video steps do not list a separate `login()` call.

```
fetchUI()
```